Tool use triggering describes how readily a model calls its tools, and Claude Opus 4.8 has a tendency to favor reasoning over tool calls. In most cases this yields better results. For scenarios that need more tool use, there are two levers. One is increasing the effort parameter, which tunes intelligence against token spend. The other is writing explicit prompt instructions about when and how the model should use its tools.